`npm run dev` is the last setup step of the copilot-kit-ag-ui finance assistant quickstart in anthropics/claude-quickstarts. Once it is running, the app is opened at http://localhost:5173, and the server logs a Console trace URL for every session. The quickstart's `CLAUDE.md` has Claude Code point that URL out to the user and propose a first prompt, for example: "If I invest $500/month at a 7% annual return, what will I have in 20 years?"